The CTO of a patient scheduling startup likes to keep everything in one account. Her production application needs the HIPAA-ready Claude API, her engineers need Claude Code with zero data retention (ZDR), and she planned to turn on both in the company's single first-party (1P) API organization. That combination isn't possible, because HIPAA readiness and ZDR cannot coexist on one 1P API organization. The startup needs separate organization IDs: a HIPAA-ready API organization, which runs with standard retention, for production traffic, and a different organization with ZDR for Claude Code. Claude Code isn't an Eligible Service, a configuration covered by Anthropic's Business Associate Agreement (BAA), on a HIPAA-ready API organization, while Claude Code with ZDR on a 1P API organization is one. The Anthropic account team sets up the HIPAA-ready API organization.